**`Name` on `BetaRequestMCPServerURLDefinitionParam`**

`Name` labels a server entry in a Go request for the MCP connector, the beta Claude API feature that gives Claude the tools of a remote MCP server. It sits beside `URL` in each `MCPServers` element. Whatever string it holds must match `MCPServerName` on the `anthropic.BetaMCPToolsetParam` in `Tools`, since that is how the toolset names its server. The request is sent with `client.Beta.Messages.New`.

```go
MCPServers: []anthropic.BetaRequestMCPServerURLDefinitionParam{
    {URL: "https://mcp.example.com/mcp", Name: "my-server"},
},
Tools: []anthropic.BetaToolUnionParam{
    {OfMCPToolset: &anthropic.BetaMCPToolsetParam{MCPServerName: "my-server"}},
},
```